**Which skill downloads reach the compliance feed**

A skill that syncs to a member's Claude app in the background leaves no download record in Anthropic's Compliance API activity feed. The same goes for a member looking at the skill in the app, or a service reading it for them. What counts is a deliberate act that puts the files on the member's device: choosing Download in Claude, saving one file out of the skill viewer, or asking a Claude app to install the skill. Each of these is logged as `claude_skill_downloaded`.